If Managed Agents methods seem to be missing from a client in a Rust project, check which cloud platform client the project uses. Anthropic's Rust SDK provides clients for cloud platforms, but Claude Managed Agents (beta) calls like `client.beta().agents().create(params)` are available on just two of them. Among the cloud platform clients, the choice is limited to `platforms::aws` and `platforms::google_cloud`.